Claude's Compliance API gained coverage of two more products in an Anthropic announcement dated August 11, 2026. The first was Claude Cowork, covered across the desktop app, web, and mobile. The second was Claude Code, covered in the command-line interface (CLI) and the desktop app. At the time of that announcement, the coverage was in beta and was offered to Claude Enterprise customers.